**Q: We'd like to watch what our Claude Approvals rules would do before they affect anyone's pull requests. Is there a dry run? I assumed new policy files start out harmless.**

A: There is a dry run, but you have to ask for it. The top-level `mode` key in `.claude/approvals.yml` takes `enforce` or `observe`, and the default is `enforce`. With `mode: observe`, the **Claude Approvals** check shows what the rules would decide, and the setting applies to every rule in the file.

```yaml
version: 1
mode: observe
rules:
  - purpose: "A change takes two people."
    paths: ["**"]
    verdict: { claude: comments, seats: 2 }
```

A rule can also carry its own `mode` key with the same two values, defaulting to the file's. Only an enforced rule applies to or covers a file. Delete the `mode: observe` line when you're ready to enforce.